**We're a small team sorting out who does what for encrypting Claude data with our AWS KMS key. What access is needed on each side?**

Setting up a customer-managed encryption key (CMEK) calls for access in both Claude and AWS.

In Claude, the required role depends on the product. Claude Platform needs an Organization Admin, while Claude Enterprise needs an Owner or Primary Owner.

In AWS, the person making the key must be able to create KMS keys and set their key policies, which means `kms:CreateKey` and `kms:PutKeyPolicy`.

Check your network rules as well. If you have any IP restriction on AWS KMS access, it has to allow Anthropic's outbound IP addresses. With no such restriction in place, that item doesn't apply to you.